Working entirely from the keyboard, a site reliability engineer wants to read through the twelve config files that changed during a Claude Code session without touching the mouse.

In the classic renderer, `/diff` opens the diff dialog above the prompt, and a few keys operate it:

* **Up and Down** select a file in the list.
* **Enter** opens the selected file's diff, which scrolls with Up and Down, or with PageUp and PageDown.
* **Esc** goes back from a diff to the list, and from the list it closes the dialog.
* **Tab** moves to the `source` picker, which appears once Claude has edited files. There, Up and Down choose between `Current` (the working tree) and a turn view (one prompt's edits, such as `T1`), and Enter confirms.

Leaving from inside a file's diff takes two presses of Esc.